**Q: It's Anthropic's own wording, so I assume the payments and financial records block needs no testing on our side. Fair?**

That assumption is mistaken: Anthropic says to test the block on your own tasks, because adding it to a system prompt can change how Claude handles ordinary work. Its instructions reach beyond payments, to account numbers, claims that a check was done, figures in reports, and messages in a person's name. Run the tasks your agent normally performs, such as drafting messages or assembling reports, with the block in place and look at the results. Testing also doesn't replace approvals. The block guides Claude and enforces nothing, so a person should approve each call to a tool that can move money.